**Q: I'm setting up a port with the Claude Code Migration Kit, and I figured that when an agent finds a gap in the rulebook mid-run, it just edits the file so the other agents benefit right away. Is that how it works?**

No, agents don't edit it. The kit's `templates/RULEBOOK.md`, the template for the rulebook that every implementer, reviewer and fixer reads before touching code, declares the document read-only inside any loop. An agent that thinks a rule should change or be added proposes an amendment, and that amendment is queued for the human. Queued amendments are then applied between batches of work. While a batch is running, the rulebook's text stays as it was when the batch began.